**Q: I've been giving Claude Code a precise list of files to open and commands to run for every task. Is that level of detail necessary?**

It isn't. Treat Claude Code like a capable colleague you're delegating to: supply context and direction, then trust Claude with the details. A prompt like this is enough:

```text
The checkout flow is broken for users with expired cards.
The relevant code is in src/payments/. Can you investigate and fix it?
```

That request names the symptom, points to the relevant area of the code and states the goal. It doesn't list individual files to read or commands to execute, because Claude works those out on its own.